**Am I right that Asana's V2 MCP server won't register my client dynamically, so I need my own credentials for Claude Code?**

That is correct. Asana's V2 MCP server does not support Dynamic Client Registration, so anyone connecting Claude Code to it must bring their own client_id and client_secret. The Asana plugin's README draws the consequence that V2 has no zero-config connect and that each user brings their own Asana OAuth app.

You obtain the two values by creating an app in the Asana developer console (https://app.asana.com/0/my-apps) and copying its Client ID and Client Secret. They are then given to Claude Code through the `--client-id` and `--client-secret` flags of `claude mcp add`.